**What the December 14, 2026 close of standalone Claude Design affects: a checklist**

Claude Design now lives in Claude, and the standalone site at claude.ai/design shuts on December 14, 2026. Work through these items before that date.

1. **Save what matters from conversations.** Chats with Claude, and comments on projects and design systems, stay behind in the standalone version and are deleted some time after it closes. Downloading a project doesn't rescue them, because downloads contain neither.

2. **Leave published pages alone.** A page published with "Publish as artifact" is already an artifact in Claude, so its link is unaffected by the close. Temporary public links are a different kind of link and expire by themselves in about an hour.

3. **Find tooling that reaches standalone projects.** After the close, the standalone version's MCP server, a `/design-login` sign-in, and `/design-sync` can no longer read or change those projects. `/design-sync` can publish your design system to Claude instead, provided you run Claude Code version 2.1.329 or later on your own computer. The `/design` command in Claude Code, which creates new designs as artifacts in Claude, carries on unaffected.

4. **Decide between moving and downloading if your organization has zero data retention (ZDR) for Claude Code.** Artifacts are off in such organizations until an owner turns them on, and projects can move only after that. ZDR doesn't extend to artifacts, so a moved project is kept until someone deletes it, unless the organization has a retention period that covers artifacts. Where the owner leaves artifacts off, people can download their projects while the standalone version is still open.